Ingrid writes an MCP server for video rendering. It accepts a trackable job and starts work, yet it never tells the client when checking on that job may start. Under SEP-1686 (Tasks), the Model Context Protocol proposal created 2025-10-20, that signal is mandatory: a receiver that creates a task MUST send `notifications/tasks/created` so the requestor knows the task exists and polling can begin.

```json
{
  "jsonrpc": "2.0",
  "method": "notifications/tasks/created",
  "params": {
    "_meta": {
      "modelcontextprotocol.io/related-task": {
        "taskId": "786512e2-9e0d-44bd-8f29-789f320fe840"
      }
    }
  }
}
```

The task ID travels in the `modelcontextprotocol.io/related-task` metadata key, and `params` holds nothing else. SEP-1686 has Final status as a historical record of the experimental `2025-11-25` feature, and the draft specification moves tasks into the `io.modelcontextprotocol/tasks` extension.